A freight broker's email-quoting tool has lived on Amazon Bedrock (bedrock-runtime) with Claude Sonnet 4.6, measuring each shipment thread before requesting a quote. The developer now plans to adopt a newer model while staying on AWS, and wants to keep that measurement.

The measurement is token counting for the Messages API. On Amazon Bedrock (bedrock-runtime) it runs through Amazon Bedrock's `CountTokens` API and supports only Claude Opus 4.6, Claude Opus 4.5, Claude Sonnet 4.6 and Claude Haiku 4.5. For any other model, the AWS options are Amazon Bedrock and Claude Platform on AWS, both of which cover all models.

The old numbers should not be carried over blindly. Models on the tokenizer introduced with Claude Opus 4.7, such as Claude Fable 5.2, count a prompt roughly 30 percent higher than models before Claude Opus 4.7, depending on content. The threads need recounting with the target model's ID.